# Reference card: `fromEnv()` on the Anthropic Java SDK v3 builders

**Applies to:** the `AnthropicOkHttpClient`, `AnthropicOkHttpClientAsync` and `AnthropicBackend` builders in Java SDK v3, which targets Claude API version `2026-10-21`.

**Role.** For credentials, `fromEnv()` fills a gap. It provides one only if the builder has none of `apiKey`, `authToken` or `configurationProvider` set.

**Call order.** It makes no difference. With a credential on the builder, `fromEnv()` takes none from the environment or from a profile on disk, whether it runs first or last.

```java
// Uses apiKey, whatever credential the environment holds
AnthropicClient client = AnthropicOkHttpClient.builder()
    .fromEnv()
    .apiKey(apiKey)
    .build();
```

**Lookup with nothing set.** The first one found is used: `ANTHROPIC_API_KEY`, `ANTHROPIC_AUTH_TOKEN`, `ANTHROPIC_PROFILE`, the workload identity federation variables, the active profile on disk. The system properties `anthropic.apiKey` and `anthropic.authToken` are treated as environment. If a key and a token are both there, `System.err` receives one warning.

**Empty values.** A key or token that is empty, in a variable or a system property, is handled as unset. The C# SDK v13 treats an empty `ANTHROPIC_API_KEY` or `ANTHROPIC_AUTH_TOKEN` the same way.

**Related failure.** Two credentials on one builder, such as `.apiKey(apiKey).authToken(authToken)`, make `build()` throw an `IllegalStateException` naming them. Set one only. `null` and an empty `Optional` are not counted.

**Differences from v2.**

- A builder with both key and token sent both.
- A key or token found by `fromEnv()` could go out alongside, or instead of, the one in code.
- An empty value was used as the key or token.